A property-maintenance dispatcher, built with Maven, is getting a Claude assistant, and the lead developer wants Anthropic's Java helper code for working with MCP on the client side. She asks what the build's XML should contain.

The client-side MCP helpers are an add-on to the Anthropic Java SDK, so the project declares two dependencies under the group `com.anthropic`, at one shared version:

```xml
<dependency>
    <groupId>com.anthropic</groupId>
    <artifactId>anthropic-java</artifactId>
    <version>3.27.0</version>
</dependency>
<dependency>
    <groupId>com.anthropic</groupId>
    <artifactId>anthropic-java-mcp</artifactId>
    <version>3.27.0</version>
</dependency>
```

The first entry brings `AnthropicOkHttpClient`, and the second brings the helpers. The same shape installs any other add-on: change `anthropic-java-mcp` to that add-on's artifact name and keep the rest. Anthropic's Platform integrations documentation lists the artifact for each cloud platform. `anthropic-java-mcp` also has its own required Java version, given in the Client-side MCP helpers documentation.